No sign at all, or just a `status` of `failed`, is what the endpoint response offers for an attestation it leaves out on an automatic control. That `failed` looks the same as the automatic check's own status, so it does not reveal that an attestation exists. As a result, a missing Activity Feed activity for that attestation goes unnoticed when you compare your security information and event management (SIEM) store with current results. This is the known limit of the daily Security posture check in the Compliance API.